Nine tools share the prefix `aws___` in one Claude marketplace listing. Three of them have names that continue with `get`: `aws___get_presigned_url`, `aws___get_regional_availability` and `aws___get_tasks`. Two end in `documentation`: `aws___read_documentation` and `aws___search_documentation`. The remaining four are `aws___call_aws`, `aws___list_regions`, `aws___retrieve_skill` and `aws___run_script`. Together they make up the tool list of the AWS MCP Server, a managed server through which agents access AWS over MCP.